**What happens when alerts arrive while Claude is busy in Claude Code**

If three alerts come in while Claude is still occupied in a Claude Code session, all three wait and are then handed over at once when the next turn starts, and Claude handles the set as a group. This follows from how channel events are delivered: they queue into the session and are processed in sequence. A channel is an MCP server that pushes outside events into Claude Code with `notifications/claude/channel`, and the feature is in research preview.